Claude Sonnet 4.5 was retired on Anthropic-operated platforms on November 30, 2026, yet it is available as a deprecated model on Amazon Bedrock (`bedrock-runtime`). Mismatches like this arise because some platforms decide their own retirement schedules, so both status and dates may depart from the Claude API's. Those are the partner-operated platforms: Claude Models on Google Cloud (Google managed) and Amazon Bedrock, which has model tables for `bedrock-mantle` and `bedrock-runtime`.